The Claude web and desktop applications are available in multiple languages. Their interface, meaning the menus, labels and settings that surround a conversation, can be shown in English or in one of several other languages, among them French, German, Hindi, Japanese and Korean. A user selects the display language from the profile menu on either platform.